**Four kinds of desktop input worth turning down**

A pause lasting several minutes, a huge keypress count, a huge scroll distance and a point beyond the screenshot's edge are all requests that a desktop driver should decline. Claude's computer toolset, in beta for the Python and TypeScript SDKs, sets no bound on `duration`, `repeat` or `scroll_amount`, so the decision falls to your code. Moving such a value into range is not the answer: a relocated point, for example, clicks where Claude didn't choose. Refuse the whole call by raising `ToolError` in Python or throwing it in TypeScript.